To have every developer who clones a repository automatically inherit the project's Claude Code configuration and context, Anthropic recommends keeping that context in a file at the repository root, committed to the main branch. Checking it into git lets it be shared between sessions and among teammates, which Anthropic says turns individual Claude Code sessions into team-aligned development experiences. The file should be named `CLAUDE.md`, according to the guide "Scaling agentic coding across your organization."